The status-report skill belongs to the Operations plugin, which Anthropic publishes in its GitHub repository anthropics/knowledge-work-plugins. A user invokes it with the slash command `/status-report`. It generates a polished status report addressed to leadership or stakeholders, and that report covers KPIs (key performance indicators), risks and action items.

```
/status-report $ARGUMENTS
```